**Session events as the record of workflow runs**

Session events are where Claude Managed Agents (beta) records the state of each workflow run, meaning each execution of a program that an agent writes to run many agents. No endpoint lists runs. A client that needs to know which runs exist, and what state each one is in, reads the session's events and works the answer out from the `workflow_run` event types it finds there.